**Q: In the Zoom plugin's `createMeetingCommand` example, I assume an open circuit breaker just makes the request throw an error?**

It doesn't throw in that case. The `createMeetingCommand` TypeScript example in the partner-built Zoom plugin's distributed meeting reference (anthropics/knowledge-work-plugins) first looks up the caller's idempotency key and returns any cached result. If nothing is cached and the circuit breaker, the guard around the Zoom API, disallows the call, the function enters degraded mode. It publishes the command to the `meeting.create.delayed` topic for delayed processing and reports the request as accepted.

```ts
const cached = await deps.idempotency.get(input.idempotencyKey);
if (cached) return cached;

if (!deps.breaker.canCall()) {
  // degraded mode: queue command for delayed processing
  await deps.queue.publish('meeting.create.delayed', input);
  return { accepted: true, mode: 'degraded_queued' };
}
```